**Q: Our Claude apps gateway routes an alias, `corp-sonnet`, to a Bedrock application inference profile. How do I get Claude Desktop to offer 1M context for it?**

List it twice in `models`, once with the plain ID and once with `[1m]` appended, using the same `upstream_model` map:

```yaml
models:
  - id: corp-sonnet
    upstream_model:
      bedrock: arn:aws:bedrock:us-east-2:123456789012:application-inference-profile/sonnet-5-prod
  - id: corp-sonnet[1m]
    upstream_model:
      bedrock: arn:aws:bedrock:us-east-2:123456789012:application-inference-profile/sonnet-5-prod
```

Claude Desktop shows the pair as one model with a 1M option. Use this manual approach when an entry names no Claude model, as yours doesn't, or when the gateway server runs a Claude Code version older than v2.1.284.

The gateway serves a `[1m]` entry without checking it, so add one only for a model your upstreams serve at 1M.